**I'm a developer and live in Claude Code. Do Anthropic's AI fluency findings apply to me?**

Possibly, but that isn't settled. The AI Fluency Index (February 2026) was built on Claude.ai conversations. While preparing the study, Anthropic ran some initial analysis that found consistency between Claude Code conversations and Claude.ai ones, and it described that result as preliminary. Claude Code is used mostly by software developers, and the report said its very different user base and functionality imply that more substantial research is necessary. Anthropic added that it would like to explore AI fluency behaviors in Claude Code, so treat the published percentages as Claude.ai figures.